On one client project, a consultant wants her Claude Code plugin to stay installed but do nothing. She needs an off switch in that project's configuration and a clean place in her script to honor it.

The complete parsing example in the plugin-settings skill of Anthropic's plugin-dev toolkit uses a field named `enabled` in the YAML frontmatter of the `.claude/my-plugin.local.md` settings file. Once the settings are loaded and validated, the script makes a quick exit if the plugin is disabled:

```bash
# Quick exit if disabled
if [[ "$ENABLED" != "true" ]]; then
  exit 0
fi
```

Placement matters here. The example has already reset any value other than `true` or `false` to `true`, so `enabled: false` is what triggers the exit. The script leaves with status 0, before it logs the configuration or runs any logic that depends on the mode.